`BetaMessage`, the `BetaTool*` classes and `BetaRequestMcpServerUrlDefinition` are beta-endpoint types in the Anthropic C# SDK for the Claude API, and they are declared in `Anthropic.Models.Beta.Messages`. That namespace also has its own `MessageCreateParams` and `Speed`, plus the configs for context editing and compaction. Shared beta constants are not there; they live one level up, in `Anthropic.Models.Beta`.

```csharp
using Anthropic.Models.Beta.Messages; // beta-endpoint types
using Anthropic.Models.Beta;          // shared beta constants
```